**Whether the Python Claude Agent SDK needs a separate Claude Code install**

A separate installation of Claude Code stopped being a requirement for the Python Claude Agent SDK with release 0.1.8, because the package started shipping with Claude Code included by default. Developers who still wished to run their own separately installed build kept that choice. They could select it through a field in the SDK's options, named `cli_path`.